**Q: Can I lock down individual tools in a C# MCP server, and will a client that gets refused go and ask the user for more permission?**

You can do the first, but the second won't follow from it. The MCP C# SDK supports per-tool authorization through the `[Authorize]` attribute, covered under Identity and Role Propagation in the C# SDK documentation.

When an `[Authorize]` check on a tool fails, the server returns a JSON-RPC error. It sends no `403` challenge, meaning the `WWW-Authenticate` header that tells a client which scope it lacks. Step-up authorization, in which a client requests a missing scope, starts from that challenge, so clients can't begin it from a failed `[Authorize]` check on a tool.